A junior developer at a logistics firm, Tomasz, wants the history of the agent his team calls "Dispatch Helper". His draft script puts that friendly name into the URL, and a reviewer has asked whether that is the right value.

The value should be the agent's ID. The Claude API's List Agent Versions endpoint (beta, Managed Agents), `GET /v1/agents/{agent_id}/versions`, has exactly one path parameter, `agent_id`. It is a string holding the ID of the agent whose versions are listed. An agent ID looks like `agent_011CZkYpogX7uDKUyvBTophP`, and it appears in an agent object's `id` field, separate from the `name` field.

```bash
AGENT_ID=agent_011CZkYpogX7uDKUyvBTophP
curl https://api.anthropic.com/v1/agents/$AGENT_ID/versions \
    -H 'anthropic-version: 2026-10-21' \
    -H 'anthropic-beta: managed-agents-2026-04-01' \
    -H "Authorization: Bearer $ANTHROPIC_API_KEY"
```

Tomasz swaps in his own agent's ID. The endpoint's other parameters, `limit` and `page`, belong in the query string and are optional.